**I run operations at a small nonprofit and just started with Claude. Do I have to explain where all our files and records are every single time?**

The approach Claude Academy shows is to tell Claude where things live once. Its example "Teach Claude where your nonprofit keeps everything" features someone in your position: an operations lead who is new to Claude. She asks Claude to learn where her organization keeps everything, so the explanation is given a single time. You can find the example in the Claude for nonprofits collection, in the group titled "See Claude for Nonprofits in action."